The `content` array of an example Messages API response with web fetch has four parts in sequence. A text block announces the fetch. A `server_tool_use` block named `web_fetch` gives the `url` in its `input`. A `web_fetch_tool_result` block follows, tied to the request by `tool_use_id`. Claude's analysis closes the array as text blocks, which carry citations if those are enabled. The first two parts look like this:

```json
[
  {
    "type": "text",
    "text": "I'll fetch the content from the article to analyze it."
  },
  {
    "type": "server_tool_use",
    "id": "srvtoolu_01234567890abcdef",
    "name": "web_fetch",
    "input": { "url": "https://example.com/article" }
  }
]
```